A bookkeeper named Tomás has written notes on how he builds spreadsheets, along with a few small scripts and reference files. He would like Claude to pick up that material when a spreadsheet job comes along and leave it alone otherwise.

That arrangement is what Anthropic calls a Skill. Its March 5, 2026 guide "Skills explained" defines Skills as folders containing instructions, scripts and resources. Claude discovers these folders and loads them dynamically when they are relevant to a task, so Tomás would gather his notes, scripts and files into one such folder. Anthropic compares Skills to specialized training manuals that give Claude expertise in specific domains. The guide's range of examples runs from working with Excel spreadsheets, which is Tomás's case, to following an organization's brand guidelines.